**Q: Isn't a confidentiality obligation that lasts forever just standard NDA language? Would triage-nda care?**

It would care. The term-and-duration check in the triage-nda skill of Anthropic's Legal plugin says to avoid indefinite or perpetual confidentiality obligations. The one exception it names is trade secrets, which may warrant longer protection. The check separates two periods. The agreement term should be reasonable for the business relationship, and 1-3 years is standard. Confidentiality survival, meaning how long the obligations continue after the agreement terminates, should also be reasonable: 2-5 years is standard, and trade secrets may be longer.